**What `invalid_scope` signals and when to resend**

`invalid_scope` is the refusal that `auth.claude.com` gives a pushed authorization request when the Claude Platform OAuth (beta) app doesn't have a scope that the request asks for. Timing can also produce it. During the few minutes after an app's scopes are changed, the change may not have reached `auth.claude.com`, and a request sent then is refused. In that second case, the fix is to wait and send the request again.